Lindiwe connects a charting MCP server to Claude Code. She knows it publishes several dashboard pages, yet typing `@` suggests none of them, and the server's resource list comes back empty. She wonders whether the connection is broken.

An empty list is expected when a server offers only MCP Apps UI resources. These are entries with a `ui://` URI or the `text/html;profile=mcp-app` media type. They are pages for a host application to render rather than content for Claude to read. Claude Code therefore leaves them out of the `@` suggestions and out of the resource list tool's results.

The entries are hidden from listings but remain reachable. If Lindiwe knows a page's URI, for instance from the server's maintainer, reading that UI resource by its URI still works.